# Worked example: a Team-plan organization with a Legacy channel in Claude Tag

Priya administers Claude Tag, the `@Claude` integration for Slack, in an organization on the Team plan. She expects the single **Respond in channels** switch on the **Slack** page but finds **Respond in all channels**. Meanwhile, people in `#design` report that mentioning Claude produces no answer.

**Finding the link.** The `#design` channel's page shows **Claude Tag version** set to **Legacy (disabled)**. That value is the earlier per-user Claude in Slack, under which a channel mention gets a notice or no reply. It also explains the layout. A Team organization whose configuration can't be expressed as one on-or-off choice gets the controls that the Enterprise plan has: **Respond in all channels**, plus an enable switch and a version setting on each workspace and channel page.

**Checking the other triggers.** **Legacy (disabled)** on the **Slack** page, a workspace, or a channel is one of four. The others are a workspace or channel set to **New** on its own page, a channel switched off on its own page, and a bundle or connector added directly to a channel.

**Changing the version.** The setting is on the **Advanced** tab of the channel's page and can't be used while Claude Tag is off there. Priya weighs **New** against **Inherit**, knowing she can switch between those two later. Setting **New** on the channel's own page would itself be one of the four triggers. **Legacy (disabled)** is listed only on a workspace or channel still set to it on its own page.